**Do the memory bump and the storage config go in separate places in the chart values?**

*Kubernetes, Azure Blob Storage, self-hosted Claude Managed Agents. Turning on the Files API preview.*

Both belong in the `server` block of your server values file: memory under `resources`, and the file store under `config.files.store`. Starting from the chart's default memory, it looks like this:

```yaml
server:
  resources:
    requests: {memory: 2560Mi}
    limits: {memory: 7Gi}
  config:
    files:
      store:
        backend: azure
        azure: {account: acmecmafiles, container: files}
```

The `2560Mi` request and `7Gi` limit already include the 1 GiB that you add for the Files API. If your deployment doesn't use the default memory, add 1 GiB to your own figures. Replace `acmecmafiles` and `files` with your account and container, then apply the change.